**Briefing: terms, licenses and provenance of the Anthropic Terraform provider**

Three matters bear on a decision to adopt the Anthropic Terraform provider, the Anthropic-maintained tool for managing an Anthropic organization and its Claude Managed Agents resources as code.

**Release status and terms.** The provider is a public beta. According to its README, this beta pre-release software is provided under the user's agreement with Anthropic (the Commercial Terms of Service are named as an example) and the Beta Services section of the Service Specific Terms. Breaking changes may occur as development continues, and they may require configurations to be updated.

**Code licenses.** A file's header shows whether the default license applies to it.

| Files | License |
|---|---|
| Files whose header names no other license | Apache License, Version 2.0 |
| Files with HashiCorp's copyright header | Mozilla Public License 2.0 |
| Files with the Go Authors' copyright notice | Contain code adapted from the Go standard library, which is under a BSD 3-Clause license |

**Provenance.** The provider has one official source address, `anthropics/anthropic`. While it runs, a provider has access to the user's Anthropic credentials. One obtained from any other address could read them, which is the reason to confirm the address in each configuration before installing.